# Where should a custom Claude widget go? A decision guide

A widget that Claude for iOS makes for you (beta; Pro, Max, and Ultra plans; iOS 26.4 or iPadOS 26.4 or later) can appear in several places. Choose by what you want to do with it.

**You want a choice of sizes: the Home Screen.** Open the Claude app once so the device receives the widget. Touch and hold the Home Screen, tap "Edit," then "Add Widget," choose Claude, and swipe to Widgets in the size you want. Tap "Add Widget," tap "Choose" on the sheet that opens, pick your widget, and tap outside the sheet.

**You want it in StandBy, in CarPlay, or on an iPad Lock Screen: the small size.** A small widget can show in all three.

**You want it near the clock: the Lock Screen.** Touch and hold the Lock Screen, tap "Customize," and tap the area above or below the clock. Choose "Claude" and add "Widgets." Tap what you just added to select which widget it shows.

**You want to run the widget's main action: a control.** A control performs that action, such as logging a glass of water. Open Control Center, tap "+," tap "Add a Control," choose "Widget action" under Claude, and select your widget. The same control can serve as a Lock Screen button or work with the Action button.

The Lock Screen therefore offers two options. A Lock Screen widget shows the widget you picked, while a Lock Screen button runs its main action.

Not every widget comes with a Lock Screen version or a control. If yours lacks either one, ask Claude to add it.